Your team wrote a valid response file twenty minutes ago, and then a message from Anthropic says that no valid response to the Case in `case_ids` was found. The sample text of a `response_requested` Safety Notice, from the beta Safety Cases API in the Compliance API, covers this situation: ignore it if a valid response file was written in the last hour. Otherwise, that `message` asks you to review the Case and write the file before the deadline. The deadline's field is `respond_by`, for example `2026-11-30T18:42:07Z`, and notices without a deadline carry `null` there.